**Finding a finished live translation in your Claude chats**

*Where does the conversation go afterward? Can I pick it back up by typing in it?*

Once a live translation ends, it appears in your chats, named for the two languages that were used, such as "English and French." You can read it, share it, rename it, or delete it.

Continuing it isn't possible, because you can't send new messages in that chat. To talk with the person again, ask Claude to translate in a new chat and start another session. Live translation, Claude's shared-phone feature for in-person conversations across languages, is in beta on Pro, Max, and Ultra plans, in Claude for iOS (iPhone only) and Claude for Android.